Seven topic quizzes, one final assessment quiz and a completion badge make up the testing side of one Claude Academy course. The first of the 8 quizzes is on working with the API. Later ones check prompt evaluations, prompt engineering, tool use, Retrieval Augmented Generation, features of Claude and the Model Context Protocol, in that order, and the final assessment quiz is last. This structure belongs to "Claude with Amazon Bedrock".